**Decision guide: fixing the options on an existing Etsy listing**

Variations & Personalization for Etsy, a plugin for Claude, comes with six skills (add-personalization, add-variations, change-option-prices, check-options, option-photos and plan-options) and the Makebox connector, which connects to mcp.makebox.ai. Three of the skills work on options that a listing already has. Here, variations are choices such as size or colour, and personalization means text, dropdown or photo upload fields for buyers.

**Does the seller want the options reviewed?** The skill for this is check-options. It examines both the variations and the personalization of a listing for mistakes. Sold-out options, odd prices, confusing names and unclear instructions are among the things it looks for.

**Does a price or stock level need to change?** This is the job of change-option-prices. Typical cases are a seller who wants a size to cost more, who restocks a colour, or who turns off a sold-out option. The change can be made at three scopes: one option, one combination of options, or the whole grid of combinations. Despite its name, the skill covers stock as well as price.

**Is the picture wrong for the option the buyer picked?** When a seller says the photo does not match the chosen option, or simply wants variation photos, option-photos applies. It links listing photos to variations, and the picture then changes as the buyer chooses a colour or style.

Sold-out options come up under two skills. They are one of the mistakes check-options looks for, and turning one off is a case for change-option-prices.